`total` and `balance` are among the key Zoho Books document fields listed by the month-end-prep skill in Anthropic's Small Business plugin: they give the document total and what is still unpaid. The list also includes `status` and `current_sub_status`, where `overdue` carries `due_days` as text, as in "Overdue by 323 days". `has_attachment` shows whether a receipt or document is attached. `reminders_sent` and `last_reminder_sent_date` record invoice chase history. `currency_code` and `exchange_rate` are per document, whereas `bcy_*` fields are in the base currency.